**I thought Claude's shell tool was only good for code. Could it check disk space, look at running processes or tweak PATH on my machine?**

It can request all three, as system tasks are a common pattern for the Claude API's bash tool. Claude asks for the command, and your application runs it and returns the output:

```bash
# Check resources
df -h && free -m
# Manage processes
ps aux | grep python
# Set up the environment
export PATH=$PATH:/new/path && echo $PATH
```

Because your application keeps one bash process alive across tool calls, the exported `PATH` remains in effect for later commands. Run that session in an isolated environment such as a container or virtual machine, as the least-privileged user that can do the work.